# Decision guide: connector, extension, browser, or computer use

Claude has several ways to reach the place where your work lives. Choose by where that place is.

**A tool such as email, docs, or a CRM.** Use a connector, which links the tool to Claude and is available wherever you use Claude.

**Apple Notes or Messages on a Mac.** Add an extension from Extensions in the Claude desktop app. A request like "Text Sam that I'm running ten minutes late" then becomes possible.

**A website, when you want to keep browsing yourself.** Use the built-in browser, a panel inside the desktop app beside your task. Claude opens sites, reads pages, clicks, types, and fills forms there while you watch each step. Its tabs and history are separate from your own browser, so Chrome stays free for you.

**A website in your own Chrome.** Use the Claude in Chrome browser extension. It lets a task running in Claude, on the web or in the desktop app, work in your Chrome, and it also opens Claude next to the page you are on.

**Installed software with no connector, or work that crosses between programs.** Use computer use, a beta feature of the desktop app in which Claude operates your screen, mouse, and keyboard. Accounting programs, design tools, and internal company apps are good fits. After you turn it on in Settings, Claude uses it unprompted when a task needs it, or when you ask directly, and Claude is moving the cursor and typing while it works.

In the desktop app, Claude usually tries a connector first and the built-in browser second. Computer use comes last, when neither fits, since clicking through one step at a time is the slowest of the three.